Yuki is building a Python research assistant that works for hours on one topic. She trims old conversation content with her own code, strips out Claude's earlier reasoning separately, and saves notes to disk with a third script. She wonders which parts have SDK support.

The Anthropic Python SDK added related features over three releases:

- Version 0.69.0 (2025-09-29) added context management features.
- Version 0.72.0 (2025-10-28) added the ability to clear thinking in context management.
- Version 0.86.0 (2026-03-18) added support for filesystem memory tools.

Context management matches her trimming code, clearing thinking matches the step that strips reasoning, and filesystem memory tools match her notes on disk. To have all three available, Yuki should install at least version 0.86.0.